An application security developer wrote his own functions for listing, searching and opening files, plus a `while stop_reason == "tool_use"` loop around the Messages API to run them. The Claude Agent SDK for Python removes that work: setting `cwd` and `allowed_tools` in `ClaudeAgentOptions` replaces hand-rolled file tools. In the vulnerability detection cookbook of April 22, 2026, Claude Code's built-in `Read`, `Grep` and `Glob` tools, scoped to the target directory, are the whole scaffold of the bug-finding agent.

```python
find_options = ClaudeAgentOptions(
    model=MODEL_NAME,
    cwd=str(TARGET_DIR),
    system_prompt={"type": "preset", "preset": "claude_code", "append": ENGAGEMENT_CONTEXT},
    allowed_tools=["Read", "Grep", "Glob"],
    disallowed_tools=["Bash"],
)
```

`MODEL_NAME` is `"claude-opus-4-7"`, `TARGET_DIR` is the code directory, and `ENGAGEMENT_CONTEXT` records the authorized scope. A single `query()` call with these options lets Claude Code run the explore-read-reason loop itself. Adding `"Bash"` to compile and confirm crashes belongs inside a locked-down container.